Right after a `role: "user"` message is a valid spot for an operator instruction inside the Claude API `messages` array, and so is right after an `assistant` message ending in server-tool use. What comes next is also restricted: either nothing, because the instruction is the final entry, or an `assistant` turn. Both conditions must hold for a mid-conversation system message, the `role: "system"` entry that supporting models such as Claude Haiku 5.5 accept.